Deciding which structured-output calls to edit for the `anthropic` Python SDK 1.x comes down to reading the value being passed. A dict literal such as `{"type": "json_schema", ...}` migrates to `output_config={"format": {...}}`. A class name, such as a Pydantic model, is left as the value of `output_format`, since a type is the one form still taken by `parse()`, `stream()`, `tool_runner()` and the non-beta `messages.count_tokens()`.

```python
# Order is a Pydantic model, so this stays
with client.messages.stream(..., output_format=Order) as stream:
    message = stream.get_final_message()
```